**Q: Quick check before I prototype: are structured outputs and Resumable Messages usable on Bedrock's `bedrock-mantle` endpoint?**

Both are, with one caveat: Resumable Messages is in beta. Claude in Amazon Bedrock serves the Messages API at `/anthropic/v1/messages` on the `bedrock-mantle` endpoint, and structured outputs is a supported feature there. Prompt caching, thinking, and citations are supported as well. A basic Messages call from the Ruby SDK looks like this:

```ruby
require "anthropic"

client = Anthropic::BedrockMantleClient.new(aws_region: "us-east-1")

message = client.messages.create(
  model: "anthropic.claude-opus-5-5",
  max_tokens: 1024,
  messages: [{role: "user", content: "Hello, Claude"}]
)
```

Model IDs on this endpoint carry the `anthropic.` provider prefix, as in the example.